**Finish setup** keeps the AWS account and bucket name you entered earlier, so it's the wrong button when Enterprise Frontier Safeguards (beta) storage on Amazon S3 needs a different name. That need arises with the **Test setup** failure "Another organization's External Storage" in two cases: the check still fails after a retest, or no other organization has used your AWS account. Choose a new bucket name, give it a key and roles of its own, and begin from **Connect storage** in the Claude Console. An identical failure on the new bucket goes to your Anthropic account team.